**How to move a Python or TypeScript app to a new Claude API version**

An Anthropic client SDK ties its default Claude API version to its major version, which is the first number in the version string. Each major version sends one API version by default. To reach a newer API version such as `2026-10-21`, you upgrade to a new major version of the SDK.

1. **Identify your package.** Python projects depend on `anthropic` from PyPI, which supplies sync and async clients and Pydantic models. TypeScript projects depend on `@anthropic-ai/sdk` from npm, which runs on Node.js, Deno, Bun, and in browsers.

2. **Look up the latest release.** The newest Python SDK is `2.25.0` and the newest TypeScript SDK is `1.25.0`. For a machine-readable list, read this JSON file, which holds the latest versions of the client SDKs and the `ant` CLI:

   ```
   https://platform.claude.com/docs/sdk-versions.json
   ```

3. **Compare the first number.** Going from an earlier 2.x Python release to `2.25.0` stays inside one major version, so the default API version stays the same. A change of default comes with a new major version.

4. **Read numbers per language.** Python's latest major is 2 while TypeScript's is 1, so compare your installed version with releases of the same package.

5. **Retest after upgrading.** Exercise the built-in features that your app relies on. In every Anthropic client SDK these include streaming, retries, error handling, and OpenTelemetry tracing.